**Diagnosing a 400 when sending events to a Managed Agents session**

A 400 on an event send can be surprising after turning on async tools in Claude Managed Agents, since the feature lets clients message the agent while tool calls are open. Three causes are worth checking. The session may have reached its budget, where a `user.message` is rejected. The request may hold both a message and an interrupt, that is, `user.message` with `user.interrupt`, while the session is at `requires_action`. Or the client may be defining an outcome in that state with `user.define_outcome`. Those last two are examples, and other requests at `requires_action` can fail the same way.